# Questions from a Gateway Operator About MCP Events Traffic

These answers describe the MCP Events extension proposal (SEP-3415, created 2026-10-05, status Final) on the Streamable HTTP transport. The SEP preserves the accepted design, and the current specification is authoritative.

**Can my load balancer rate-limit by event type without parsing JSON?**
Yes. Clients MUST put the event name from `params.name` in the `Mcp-Name` header, defined by SEP-2243, on `events/poll`, `events/stream`, `events/subscribe` and `events/unsubscribe`. The core protocol fills the header from the same field for `tools/call` and `prompts/get`.

**Should I require `Mcp-Name` on every events request?**
No. `events/list` has no `params.name` and arrives without it. It does have `Mcp-Method`, which holds the JSON-RPC method name on every request.

**Can I route by region or tenant?**
You can if the server exposes that argument. A server MAY annotate an `inputSchema` property with `x-mcp-header`, the annotation Streamable HTTP defines for tool parameters. Given this property:

```jsonc
"region": { "type": "string", "x-mcp-header": "Region" }
```

your gateway sees requests like this one:

```http
POST /mcp HTTP/1.1
Mcp-Method: events/poll
Mcp-Name: incident.created
Mcp-Param-Region: us-west1
```

**Why will the server team not expose a certain argument?**
Intermediaries on the network can read header values. Servers SHOULD NOT annotate arguments that may hold sensitive data, such as a filter on a sender address.

**What happens when an argument header disagrees with the body?**
The server validates `Mcp-Param-*` headers against the request body. It rejects a mismatch with HTTP `400 Bad Request` and `HeaderMismatch` (`-32020`). The client SHOULD then fetch `events/list` again and retry with the headers that the current `inputSchema` requires.